A six-person web agency has no device management policy for Claude Code on its Macs. The lead developer, who doubles as the IT person, still wants Claude Desktop to connect only to the agency's development server. Everyone signs in with a Claude account.

She doesn't need mobile device management (MDM) for this. When a computer has no MDM policy for Claude Code, Claude Desktop's SSH settings keys go in the managed settings file. Those keys are `sshConfigs` for saved connections, `sshHostAllowlist` for approved hosts, and `disableDesktopLocalSessions` for turning off local sessions. On macOS, the file is `/Library/Application Support/ClaudeCode/managed-settings.json`, and she places it on each Mac:

```json
{
  "sshHostAllowlist": ["dev.example.com"]
}
```

If a computer does have Claude Code's MDM policy, the keys belong in that policy.